**Everything in my CSS is transparent, yet my MCP App still shows a white or near-black backdrop in Claude. Where is it coming from?**

The browser is painting it. When an iframe document's `color-scheme` differs from that of the embedding page, browsers give the iframe an opaque canvas backdrop, white in light mode and near-black in dark mode. Claude renders MCP Apps in an iframe, so your document is subject to this behavior. Declare both schemes in the document head:

```html
<meta name="color-scheme" content="light dark" />
```

The tag opts your document into whichever mode the host is using, and the browser then drops the backdrop. It has a second benefit: Claude's style tokens use CSS `light-dark()` values, and the declaration lets them resolve correctly.